**Idle time while the second tool call is still streaming**

*Q:* When I stream from the Claude API, the first tool call is visibly complete well before the response is. How do I detect that, and may I act on it?

*A:* Each tool call in a streamed response ends with its own `content_block_stop` event, so your loop can launch an independent tool at that event. Only do this for read-only tools. The usual rule is to check the stop reason before running any tool, and an early start is a deliberate exception to it. Two checks are required: validate the parsed input against the tool's schema before starting, and throw the result away if the response ends with any stop reason other than `tool_use`.